Someone adds a per-turn reminder that is injected and later stripped, and a previously clean harness starts editing its history again. With Claude API models that have preserved thinking, like Sonnet 5.5, this invalidates thinking blocks after the edit. A build pipeline can catch it by replaying recorded multi-turn conversations, one per traffic class, in a mode where mismatches fail the request. That mode is the `"error"` value of `prefix_mismatch_behavior`, and CI is where it belongs.